**A resumed session that stalls on a huge table**

When resuming a Claude Code session stalled and that session held a very large Markdown table, the delay could come from re-rendering the table row by row. That behavior belongs to Claude Code releases before v2.1.208, which rendered all rows with no cap. The current display stops after 200 rows for tables longer than that, keeps the full table in the conversation, and prints `… N more rows not shown` for the rest.